Episode number, guest names and recording location: a podcast search tool wants Claude to see all of this alongside each transcript. So far the developer has glued everything into one long heading string.

A document block in the Claude API has two optional descriptive fields. `title` is limited in length, which makes it a poor home for a pile of details. `context` is the useful place for document metadata, written either as ordinary text or as stringified JSON. Both fields are passed to the model. With the citations feature enabled, however, Claude cannot cite from either of them; quoted passages come only from the block's `source` content. In Python:

```python
import json

block = {
    "type": "document",
    "source": {"type": "text", "media_type": "text/plain", "data": transcript},
    "title": "Episode 42",
    "context": json.dumps({"guests": ["R. Ito"], "location": "Studio B"}),
    "citations": {"enabled": True},
}
```